A finance lead in California learns that a worker treated as a contractor for a year may have been an employee all along. He asks legal what the company could be exposed to and why this is not just a relabeling job.

According to the worker-classification skill in the employment-legal plugin of Anthropic's claude-for-legal GitHub repository, classifying an existing arrangement is a liability assessment, not a planning exercise. The skill lists the remediation implications:

- back pay, including overtime and meal/rest premiums
- unpaid employer-side payroll tax
- benefits eligibility that was denied
- unemployment and workers' comp back-exposure
- state penalties (in California, PAGA)
- IRS § 530 relief analysis
- in strict-test jurisdictions with ongoing work, the prospective exposure of letting it run another day

The skill analyzes only proposed engagements, so it tells Claude to stop before intake when the arrangement already exists.